**Q: Which compliance event fires when a user shares a Claude chat?**

Look for `claude_chat_snapshot_created` in the Compliance API activity feed, which you query with `GET /v1/compliance/activities`. This activity records that a user created, or shared, a chat snapshot.

Each one includes two required string fields: `claude_chat_id` for the conversation and `claude_chat_snapshot_id` for the snapshot. Because neither is optional, the creation activity always lets you tie a snapshot to its conversation. That is worth storing, since the related `claude_chat_snapshot_deleted` and `claude_chat_snapshot_viewed` activities treat `claude_chat_id` as optional and nullable.

```
GET /v1/compliance/activities?activity_types[]=claude_chat_snapshot_created
```